A developer running a hotel booking assistant on the Claude API has estimated savings for five possible changes. Swapping to a smaller model tops the list, so she plans to do that first and prompt caching last.

The savings ranking has a narrower job than that. It decides which cost levers are worth trying and where the evaluation budget goes. The order of application is fixed separately: free wins first, then effort and budgets, then model choice.

Free wins, such as prompt caching, input-token cleanup and batch processing, lower the bill without lowering output quality. Effort, budgets and model choice are tradeoffs that exchange cost for intelligence, and overshooting on them costs quality. Model choice comes last because it sets the intelligence ceiling. She therefore applies caching first and the model swap at the end. One exception exists: a project running a hillclimb loop against an eval explores model and effort combinations early.